**We're in the middle of rolling out Centralized Management for Claude. I figure our Tenant Restrictions header can stay as it is, since our org ID is already in it. Right?**

It needs one more entry. Organizations that use Centralized Management, or are setting it up, must also add their parent organization ID to the `anthropic-allowed-org-ids` header. That is the header your network proxy injects for Tenant Restrictions, the network-level access control available to Enterprise plans and Console organizations.

In Claude, the parent organization ID is under Organization settings > Organization and access. In Console, it is under Settings > Organization. Add it to the comma-delimited list next to your existing UUID, with no spaces:

```
anthropic-allowed-org-ids: <your-org-uuid>,<parent-org-uuid>
```